A technical writer is fixing links in a company wiki. He swaps in the new repository name for Anthropic's trip-planning example, keeps the rest of the old path, and the link still leads nowhere.

The folder name changed too. The road trip planner, an example app for Claude Managed Agents (Anthropic's hosted runtime for stateful, tool-using agents), was stored as `roadtrip_planner`, with an underscore, in anthropics/claude-cookbooks. In anthropics/claude-quickstarts the directory is `roadtrip-planner`, with a hyphen. The rename is one of three things that changed in the move. The full paths compare like this:

```
claude-cookbooks:    managed_agents/roadtrip_planner
claude-quickstarts:  managed-agents/roadtrip-planner
```

The parent folder is hyphenated in the new location as well. The writer should replace the whole path with `managed-agents/roadtrip-planner`.